A full drift analysis, rebalancing options, tax-aware trades and a rationale memo are left out of an advisor's client review prep doc and offered separately through `/portfolio-rebalance-review`. The offer takes up one closing line at the end of Portfolio Review, which keeps that part of the document at the depth of a meeting summary. This division of work is set by the `/pre-meeting` skill of Claude for Financial Advisors, a plugin from Anthropic.